**We maintain one service on the Messages API and another on Claude Managed Agents. How does domain filtering differ between them?**

The field names match and the placement differs. Both products use `allowed_domains` and `blocked_domains` to control which hosts `web_search` and `web_fetch` can reach.

With the Messages API, the field belongs on the `web_search` or `web_fetch` tool in the request. With Managed Agents, which uses the beta header `managed-agents-2026-04-01`, it belongs on the agent toolset, in the `configs` entry for that tool:

```python
{
    "type": "agent_toolset_20260401",
    "configs": [{"name": "web_fetch", "blocked_domains": ["ads.example.com"]}],
}
```

If the two services share a list of domains, check its length before reusing it, because Managed Agents caps each list at 64 domains.